**Q: Tunnel tokens expire anyway, so after a contractor rolls off our Claude Enterprise MCP tunnel project can we just wait it out?**

Don't wait. Tokens and certificates for a Claude Enterprise MCP tunnel do have expiry dates, and you should track them, but a departure has no effect on a token. It remains valid after the person who created or deployed it is gone. Handle the contractor's exit directly:

1. Replace each connect token they handled. `tunnel-client` uses this token for its outbound connections to Anthropic.
2. Ask an Owner (Owner or Primary Owner role) to revoke the setup token, which can add a certificate authority (CA) to the tunnel.
3. After the revocation, check the tunnel's CAs.